# Timeline: from manifest build to sign-in in the Claude Office add-in

**Stage 1: build.** An administrator runs `/claude-for-msft-365-install:manifest`, a command in the plugin hosted in Anthropic's anthropics/financial-services repository. Its script, `scripts/build-manifest.mjs`, fetches the canonical manifest and appends the organization's cloud config to the taskpane URL. Ordinary settings become query parameters, while `gateway_token`, `azure_api_key`, `google_client_secret`, `otlp_headers`, `inference_headers` and `mcp_servers` are placed after `#`. A manifest from an earlier version should be regenerated and redeployed. The script refuses `entra_scope` (the key requesting an access token) without `graph_client_id` (the organization's own Entra app), but it passes any non-blank scope string.

**Stage 2: initialization.** The add-in reads `entra_scope` and `graph_client_id` from the manifest to initialize NAA for sign-in. Extension attributes and the bootstrap endpoint come later, so neither key can arrive through them.

**Stage 3: sign-in.** The add-in detects the tenant's national cloud from the authority host Office reports and resolves the matching Graph and Entra endpoints, which spares most sovereign tenants any cloud config. GCC-High, DoD and 21Vianet tenants still need `graph_client_id`, as Anthropic's multi-tenant app exists only in the commercial cloud. The `graph_cloud` key names the cloud explicitly. It is an enum tied to fixed endpoint pairs, never a URL:

- `global` is the omissible default, for Commercial or GCC.
- `us-gov-high` (GCC High) and `china` (21Vianet) are auto-detected and set only to pin them.
- `us-gov-dod` is always required for DoD, whose shared authority host makes auto-detect choose GCC High.

Entra also validates scope syntax at this stage, so a malformed `entra_scope` surfaces here as an `AADSTS` error.